**Q: So I granted Screen Recording weeks ago, everything worked, and now my Mac is asking about letting something "bypass the system private window picker" when the computer-use-best-practices agent runs. Did I break my settings?**

That dialog is expected. On macOS 15 (Sequoia) and later, a separate "bypass the system private window picker" dialog appears the first time the agent from the computer-use-best-practices quickstart in anthropics/claude-quickstarts takes a screenshot, and roughly once a month thereafter. The quickstart's README explains that it is a macOS-level reauthorization for legacy screen-capture APIs. It is independent of the Screen Recording toggle in System Settings, so it shows up even when that permission is granted. Click **Allow**.